**Why did Zoom pick Claude as one of its models?**

Anthropic's case study on Zoom gives three reasons: Claude's accuracy, its quality and its safety features, which align with Zoom's commitment to responsible AI. The case study adds that Anthropic's focus on safety and human-driven development resonated with Zoom's own approach to responsible AI. It also credits Claude's capabilities with letting Zoom develop new AI features quickly without compromising quality or security. Zoom uses Claude in Zoom AI Companion, its AI assistant, as part of a federated approach that includes other third-party models as well.